**Q: If I set `defaultModelEffort` to `max` in Claude Desktop on 3P and our default model doesn't have that level, does the setting just get thrown away?**

No, the level is adjusted. The `defaultModelEffort` key in Claude Desktop on 3P (third-party), available since version 2.110.0, sets the starting effort for the default model, meaning the first listed model. When it names a level the model does not offer, the level becomes the nearest lower one that the model has. For example, if a model's highest level is `high`, a value of `max` or `xhigh` starts it at `high`. When no lower level exists, the model starts at its own lowest level. The accepted values are `low`, `medium`, `high`, `xhigh`, and `max`.